The vendor-agreement-review skill in Anthropic's commercial-legal plugin treats a data processing agreement (DPA) incorporated by reference as part of the contract, even though the reviewer does not have it. This covers wording such as "available at [URL]", "as set forth at [URL]" or similar. Claude is told to note it in the Orient table, the Step 1 summary of the deal, and in the review memo, and not to proceed as if the DPA were absent. The skill states: "A missing DPA and an unread DPA are different gaps — label them differently."